Wanting the newest release of a team plugin, a marketing operations engineer types `latest` into the URL where the version belongs, and the shortcut does not work. The Download Plugin Version Archive endpoint of Anthropic's Plugins API, available to Claude Enterprise organizations, needs two specific IDs in its path:

```
GET /v1/organizations/plugins/{plugin_id}/versions/{version}/content
```

`plugin_id` is the ID of the Plugin, a string with the prefix `plugin_`. `version` is the ID of one Plugin Version, a string with the prefix `pluginver_`. This endpoint does not accept `latest` as the version. Even when the newest release is the goal, the engineer has to put that release's own `pluginver_` ID into the path.